**Q: Our gateway serves a bunch of models. How do I get them to appear in Claude Code's `/model` picker?**

Enable gateway model discovery, which is off by default. Set `CLAUDE_CODE_ENABLE_GATEWAY_MODEL_DISCOVERY` to `1` while `ANTHROPIC_BASE_URL` points at an Anthropic-compatible gateway, and Claude Code fills the `/model` picker from the gateway's `/v1/models` endpoint.

```bash
export CLAUDE_CODE_ENABLE_GATEWAY_MODEL_DISCOVERY=1
claude
```

You may not see everything the gateway lists. If your session receives an `availableModels` allowlist, Claude Code still filters the discovered models through it. When a model you expected is missing from the picker, check that allowlist as well as the gateway's `/v1/models` response.